An aquarium retailer's Python job asks Claude for a book-length reef-keeping handbook, which keeps ending mid-chapter. The developer wants it finished without writing a loop, and with at most three follow-up requests.

Resumable Messages, a Claude API beta that continues a paused turn with a resumption token, has a Python SDK helper for this:

```python
from anthropic import Anthropic, BetaAutoResumeMiddleware

client = Anthropic(middleware=[BetaAutoResumeMiddleware(max_resumes=3)])

with client.beta.messages.stream(
    model="claude-opus-5-6",
    max_tokens=32768,
    messages=[{"role": "user", "content": "Write a 20,000-word reef-keeping handbook."}],
) as stream:
    response = stream.get_final_message()

print(response.stop_details)
```

`max_resumes=3` limits each turn to three resuming requests. The call has no `resumption` or `betas` argument, because the SDK enables the feature and sends the beta header. The API bills each request. The handbook can be unfinished if the turn reaches the limit or gets no token, so the job must check the last response before publishing.